**`"project"` and `"local"` in the Agent SDK's `settingSources`**

Two values of the Agent SDK's `settingSources` option (`setting_sources` in Python) load configuration from the working directory:

- `"project"`: the session loads `.claude/settings.json`, runs its `SessionStart` hooks, and can start the MCP servers in `.mcp.json`.
- `"local"`: the session loads `.claude/settings.local.json` and runs that file's `SessionStart` hooks.

Either value lets a session run commands from the working directory at startup, and so does omitting the option.